`model` and `usage` are recorded by the eval runner for every case in the `/claude-api build-eval` workflow, which builds evals for Claude-powered apps. That recording does not depend on `perf_fields`, the side-channel metrics (measurements besides output quality) selected for the eval, because the selection governs only what gets displayed. One consequence is that `cost_usd` can be added later even when cost was not among the original picks.